Connected apps with a booking or purchase flow do not let Claude complete transactions by itself. These are apps a person has linked to Claude through which something can be booked, bought, or reserved. Claude checks with the person before taking any of those actions on their behalf, and the person confirms the details before anything becomes final. Claude does not transact on its own.